**What the asterisk changes**

During code review at a concert-ticketing startup, someone proposes shortening a pattern so that new EKS workers can call the Claude API without further setup. The `inference` namespace also hosts a log shipper that never uses Claude.

The pattern is the `subject_prefix` of a federation rule in Workload Identity Federation (WIF), which is compared with the pod token's Kubernetes `sub` claim. Ending it with `*` turns it into a prefix match:

```json
"subject_prefix": "system:serviceaccount:inference:*"
```

That form is appropriate only when every service account in the namespace should map to the same Anthropic service account. Here the log shipper's service account should not, so the proposal fails that test. The team keeps the exact `system:serviceaccount:<namespace>:<name>` value with no `*`:

```json
"subject_prefix": "system:serviceaccount:inference:inference-worker"
```